`event.id`, as the Anthropic Python SDK exposes the top-level `id` of a Claude Managed Agents webhook, is the key for deduplication. It is assigned per event, not per delivery, so every retry carries it unchanged; the `webhook-id` header has the same value. In this Flask handler fragment, `event` comes from `client.beta.webhooks.unwrap()` and `seen_event_ids` is the application's own set of handled IDs:

```python
if event.id in seen_event_ids:
    return "", 204
seen_event_ids.add(event.id)
```